# Which repositories belong in a Claude Code project?

Projects in Claude Code (public beta on Pro, Max, Ultra, Team, and Enterprise plans) let Claude run related tasks as parallel threads. A cloud thread is a thread that runs as a cloud session rather than on your computer. Each repository can reach those threads in one of two ways, and most projects use both.

**Attach it to the project when nearly every task needs it.** You can do this in the **New project** dialog, in **Project settings > Environment**, or by asking Claude in the project conversation. From then on, every cloud thread clones the repository and begins with its code and `CLAUDE.md` loaded, even when the task never touches that code.

**Leave it off when only occasional tasks need it.** A cloud thread that needs a repository the project lacks can add it to itself, and a note in the thread says the addition applies to this thread only. Two consequences follow. The clone arrives partway through the task, so that repository's `CLAUDE.md` was absent when the thread started. The next thread also starts without the repository.

Leaving a repository off doesn't relax any access requirement. A repository that a thread adds to itself still needs the Claude GitHub App installed on it and push access from your GitHub account, the same as a project repository.

**When the work spans many repositories**, for example one feature with server, web, mobile, and desktop code, attach just the one or two that almost all tasks touch. Name the rest in the project instructions, the text that each new thread receives, so Claude knows where the other code lives. Cloud threads then start small and fetch additional repositories only for the tasks that call for them.